Garner Health's teams working on core intellectual property had been the most skeptical of skipping permissions before Claude Code's auto mode existed. Auto mode uses a classifier to evaluate each action an agent wants to run and to block ones that look potentially harmful. According to Anthropic's article "Running auto mode in production," dated August 7, 2026, these teams learned to tune the classifier's injected prompts, making them more or less permissive for their work.